**`claude_code.lines_of_code.count`**

`claude_code.lines_of_code.count` is a unitless OpenTelemetry counter that Claude Code increments when code is added or removed. Along with the standard attributes, it has two of its own. The `type` attribute is either `"added"` or `"removed"`. The `model` attribute holds the identifier of the model that made the change, for example "claude-sonnet-5".